`workspace_role` is a required string argument of the `anthropic_workspace_member` resource in the Anthropic Terraform provider. It sets the role of the new Workspace Member, that is, the role the user holds in the Workspace. Four values are available: "workspace_admin", "workspace_developer", "workspace_restricted_developer" and "workspace_user". The value `workspace_billing` is not allowed for this argument. The block below uses one of the accepted roles.

```terraform
resource "anthropic_workspace_member" "example_workspace_member" {
  workspace_id   = anthropic_workspace.example_workspace.id
  user_id        = "user_01WxYzAbCdEfGhJkMnPqRsTu"
  workspace_role = "workspace_restricted_developer"
}
```